**I'm templating values files for an Autopilot cluster and a default Standard cluster. Same DNS line for both?**

They differ. For the `cma-sandboxes` Helm chart (self-hosted Claude Managed Agents, beta), the top-level `gke` setting follows the DNS setup.

Autopilot uses Cloud DNS for GKE. Any Cloud DNS cluster takes this value, whether or not it has NodeLocal DNSCache:

```yaml
gke: {dns: cloudDns}
```

New Standard clusters default to kube-dns with NodeLocal DNSCache, which takes this value:

```yaml
gke: {dns: nodeLocalCache, kubeDnsUpstreamIP: <address>}
```

Fill in `<address>` with the output of this command:

```bash
kubectl -n kube-system get svc kube-dns-upstream -o jsonpath='{.spec.clusterIP}'
```